Claude can sometimes obtain information without a prompt even though you require approval for the tool you expected it to use. A different tool, in that connector or another, may lead to the same information, and your approval requirement doesn't extend to it. This follows from how the "Always ask" connector permission works in chat and Claude Cowork: it applies only to the chosen tool. To be asked on those other routes too, give the "Always ask" setting to the tools that reach that information, wherever the option exists.